Lars has raised his profit forecasts for a medical device maker. A colleague on the sales desk asks what this does to his view of what the shares are worth.

The "Valuation Impact" step of the `model-update` skill, in Anthropic's `anthropics/financial-services` repository, recalculates valuation with the updated estimates and lays the results out like this:

```
| Valuation Method | Prior | Updated | Change |
|---|---|---|---|
| DCF fair value | | | |
| P/E (NTM EPS × target multiple) | | | |
| EV/EBITDA (NTM EBITDA × target multiple) | | | |
| **Price Target** | | | |
```

DCF stands for discounted cash flow, and NTM for next twelve months. The P/E (price-to-earnings) row multiplies NTM earnings per share by a target multiple. The EV/EBITDA row, relating enterprise value to earnings before interest, taxes, depreciation and amortization, multiplies NTM EBITDA by a target multiple. Lars can show his colleague the prior figure, the updated figure and the change for each row.